**Q: Our batch job marks a task complete at the first `end_turn`. That worked until we enabled dynamic workflows on our Claude Managed Agents agent. What should the check be now?**

Use a two-part check, because an idle event alone doesn't prove completion once workflow runs (background executions of agent-written programs) are involved. In the Managed Agents beta, the work is done only when both conditions hold, in this order:

1. Each run that you saw created has sent its `workflow_run.status_ended`.
2. After that, `session.status_idle` arrives with `stop_reason` `end_turn`, and your own request, such as an interrupt, didn't cause it.

An `end_turn` that shows up while a run is still open fails the first condition, so the job should keep reading the event stream.